**Picking the second model yourself after a refusal**

A team may want its own code to decide which Claude model takes over a declined request. Claude Platform allows that: the application spots the refusal, resubmits the request to a model it chooses, and continues the remaining turns there. Some settings may need changing on the way. Claude Sonnet 5, for instance, doesn't support `system` messages inside `messages`, so they are left out of a retry to that model, no credit token is sent, and they stay in the stored history. This approach is called your own retry, as distinct from server-side or client-side fallback.